**Our Google Cloud admins say their policy can only allowlist entire organizations, not individual service accounts. Meanwhile the command for linking our project in Anthropic's Verification Portal dies with "not in permitted organization". How do we get unstuck?**

Ask your Anthropic account team for the ID to allow, and pass it to your admins. That's the route for a policy that can allow only whole organizations.

The error you got is another wording of "do not belong to a permitted customer", and the fix is the same for both. Your Google Cloud organization admins need to let this project grant a role to Anthropic's verifier service account. The command itself names that service account, so admins with a more granular policy can take it from there. Once the policy allows the grant, run the command again.